Which model goes in the config file? A solo founder is starting a tool that reads a repository, edits files across many steps and also drafts pull request descriptions. She has no benchmark results yet and wants one sensible starting point.

On the Claude API, the recommended default for most work, complex agentic coding included, is Claude Opus 5.6, with the ID `claude-opus-5-6`. The previous Opus model is Claude Opus 5.5 (`claude-opus-5-5`). A first call with the `ant` CLI:

```bash
ant messages create \
  --model claude-opus-5-6 \
  --max-tokens 1024 \
  --message '{"role": "user", "content": "Hello, Claude"}'
```

Claude Opus 5.6 requires 30-day data retention, although some organizations qualify to use it with zero data retention (ZDR). Anyone with a ZDR arrangement or on a cloud platform should check the model-specific requirements first, since a configuration that doesn't meet them gets a 400 error.